Opening connectors, checking the analytics dashboard, choosing the next team to receive access, and reconsidering spend caps are recurring jobs for whoever keeps Claude Enterprise running at a company. A person who does them weekly in the admin console matches the intended audience of the Claude Academy course called "Deploying Claude Enterprise with Confidence."